**Q: One of our developers runs several agents in parallel inside a single Claude Code session. At the gateway it's all one blob of spend. Can I split it up?**

Yes, with two request headers. `x-claude-code-agent-id` identifies the subagent that issued the request. It is present only on requests from an agent that Claude Code spawned inside the session, so main-conversation requests won't have it. Combine it with the session ID in `x-claude-code-session-id` to attribute cost to each parallel agent. For nested agents, where one agent spawned another, Claude Code also sends `x-claude-code-parent-agent-id`, which identifies the agent that spawned the requesting one. That parent header is present only for nested agents.